Someone building a subtitle translation service gives an agent one transcript and expects one translated file back. Listing the job's files returns an extra entry, and it turns out to be the original transcript that she supplied.

That is expected in Claude Managed Agents. When `client.beta.files.list` in the TypeScript SDK is called with a session's ID as `scope_id`, the list holds the files mounted into the session as well as those the agent wrote to `/mnt/session/outputs/`. Mounted files are the inputs attached through the `resources` array at session creation. Each entry has a `downloadable` field, and checking it lets her skip entries that can't be downloaded:

```typescript
const files = await client.beta.files.list({
  scope_id: session.id,
  betas: ["managed-agents-2026-04-01"],
});
for (const f of files.data) {
  if (!f.downloadable) continue;
  const resp = await client.beta.files.download(f.id);
}
```

The check comes before the download call, so skipped entries are never requested.